An organization that works with plugin marketplaces from Python may need to list them, look at one, or modify one. Listing is a GET on /v1/organizations/plugin_marketplaces and yields `SyncPageCursor[PluginMarketplace]`. Fetching and modifying share the path /v1/organizations/plugin_marketplaces/{marketplace_id}: GET reads it, POST changes it, and either gives back a single `PluginMarketplace`. The Anthropic Python SDK names these three operations `list`, `retrieve` and `update`, all on `client.organization.plugin_marketplaces`.

```python
client.organization.plugin_marketplaces.list(**params) -> SyncPageCursor[PluginMarketplace]
client.organization.plugin_marketplaces.retrieve(marketplace_id, **params) -> PluginMarketplace
client.organization.plugin_marketplaces.update(marketplace_id, **params) -> PluginMarketplace
```